A platform engineer at a publishing house is adapting a bulk submission script from Google Cloud to AWS. In the Google Cloud version the workspace ID sat inside the URL, and she cannot find a spot for it in the AWS address.

On Claude Platform on AWS, the example for creating a Message Batch, a group of Messages API requests processed together, names the workspace in a request header. The URL `https://aws-external-anthropic.$AWS_REGION.api.aws/v1/messages/batches` contains only the region and the path. The workspace goes here:

```bash
-H "anthropic-workspace-id: $ANTHROPIC_AWS_WORKSPACE_ID"
```

She sets the `ANTHROPIC_AWS_WORKSPACE_ID` environment variable to her workspace ID and adds that line to the curl command. It sits beside `Content-Type: application/json`, `anthropic-version: 2026-10-21` and `x-amz-security-token`, in a request signed with AWS SigV4.